**Just installed the TestDino plugin and I'm not sure what to actually type. What sort of requests is the releases skill built for?**

The `testdino-releases` skill, which handles releases (milestones) in a TestDino project, lists four good requests:

- list releases in a project
- show details for release MS-12
- create a sprint or iteration release
- update release dates or status

These line up with the four tools that the skill covers: `list_releases`, `get_release`, `create_release`, and `update_release`. In the second example, MS-12 is a counter-style ID, which the `releaseId` parameter accepts as an alternative to the internal ID.